TreppMCP's data layer supports drilling into detail as well as finding and screening records. Through this layer of Trepp's Claude marketplace connector, users can examine financials, occupancy, leases, loan terms, servicing and watchlist status, collateral exposure and bond-level detail. Data is one of the connector's three layers, alongside knowledge and analytics.